Aroha works in an Auckland office and has a habit of adding her time zone to every request when she asks Claude Desktop about "tomorrow's meetings" or "today's mail". Without that, the dates are read as UTC.

Her administrator can remove the need for the workaround with an optional scope on the local Microsoft 365 connector. `MailboxSettings.Read` lets the connector read the user's mailbox time zone, so dates in requests follow the user's local time instead of UTC. It isn't in the standard read set. The administrator adds it to the `scope` field (**Access** in the admin console and the in-app configuration window), lists the standard scopes to keep alongside it, and makes sure that everything listed is also consented on the app registration.